**Q: I'd like to lint our agent definitions before leaving self-hosted Claude Managed Agents 0.17.0. What newly stops a session from starting?**

Releases after 0.17.0 added two checks to lint for.

1. **Tool name prefix:** An agent can't start sessions if it has a custom tool whose name begins with `ant__`.
2. **Skill version mismatch:** Sessions don't start when a coordinator and its subagents write the same skill's version in different ways. `latest` and the newest version number count as different values.

For a mismatch, choose one value, use it everywhere, and point the coordinator to the updated subagents. For the prefix, rename the tool in a new agent version. The move to 0.20.0 adds a related rule: an agent and its subagents can't have two different skills with the same `name`.